The m5-onboard skill in Anthropic's cwc-makers plugin warns against unplugging an M5Stack device during the FLASH stage, especially on native USB, because a mid-flash disconnect leaves the internal flash in an inconsistent state. The skill says the mask ROM is in silicon and survives a corrupted flash as long as the USB PHY is intact. It is usually reachable afterwards by pressing BtnG0 alone or doing the full BtnG0+BtnRST sequence. Recovery means re-running `m5-onboard go`, which is idempotent and will re-enter download mode, re-flash and re-push the apps.